**How to set up and use the 1Password integration for Claude**

Anthropic's 1Password integration for Claude, announced in beta on July 16, 2026, allows Claude on a Mac to finish browser tasks that need a sign-in by using logins kept in 1Password. The password is not shown to Claude. The steps below follow the requirements given at that announcement.

1. **Check the platform and plan.** The beta runs in Claude Desktop on macOS and works with Claude in Chrome. Four plans are eligible: Pro, Max, Team and Enterprise.

2. **On Team or Enterprise, have it turned on.** On these two plans, an Owner or Primary Owner must turn the integration on first.

3. **Prepare the software.** Install the required apps and extensions and set them up.

4. **Connect 1Password.** Go to Settings > Connectors and connect 1Password there.

5. **Answer the request at a login.** Once Claude arrives at a login during a browser task, 1Password displays the item that Claude requested. An item here means an entry stored in 1Password. You then make one of three choices, using biometrics:
   - approve the item that Claude requested,
   - swap it for another item, or
   - deny the request.

Steps 1 to 4 are preparation. Step 5 takes place during a task, at the point where Claude needs to sign in.